**Q: A colleague and I both ran the portfolio rebalance review and got different next-step suggestions at the end. Why would the list change?**

A: The portfolio-rebalance-review skill in Anthropic's Claude for Financial Advisors plugin tells Claude to offer only directions that the particular run can actually deliver. An analysis-only pass has no draft plan or rationale memo, so there is nothing in either to go deeper into. If Step 2b, the risk and stress-test analytics step, didn't happen because the analytics platform isn't connected, the analytics are offered as something that could be run, not as something waiting to be shown. If the advisor didn't agree to saving the portfolio to the platform, Claude offers neither the analytics nor anything that reads them.